An open-source maintainer wants her code to be in place the moment an agent begins work. Today the job involves two files, and next month it may involve the whole project, which lives on GitHub.

Claude Managed Agents covers both cases with one field. When she creates a session, the single run that binds an agent to a container environment, the `resources` parameter of `client.beta.sessions.create` puts data into the container before the agent starts. For files already uploaded through the Files API, the Anthropic Python SDK call is:

```python
session = client.beta.sessions.create(
    environment_id=env.id,
    agent={"type": "agent", "id": agent.id, "version": agent.version},
    resources=[
        {"type": "file", "file_id": calc_file.id, "mount_path": "calc.py"},
        {"type": "file", "file_id": test_file.id, "mount_path": "test_calc.py"},
    ],
    title="Fix the calculator",
)
```

The same `resources` field can clone a GitHub repo instead of mounting individual files, so the larger job uses the same parameter.